**What values does `--provider` take on `claude-security`?**

It takes one of four values. A scan with the Claude Security plugin's `claude-security` shell command in its Linux sandbox needs `--provider`, set to the provider that receives your code:

| Value | Provider |
| :- | :- |
| `anthropic` | Paid plan or Anthropic API |
| `bedrock` | Amazon Bedrock |
| `vertex` | Google Cloud's Agent Platform, formerly Vertex AI |
| `foundry` | Microsoft Foundry |

Someone on Google Cloud's Agent Platform, for instance, would run this in their repository:

```bash
claude-security --provider vertex
```

If you're unsure which one applies, `/status` in Claude Code helps you find it. On Windows, `--no-sandbox` replaces `--provider`, and the scan runs in auto mode with your user's access.